Claude Mythos 5.2 has a base price of $8 / MTok for input and $40 / MTok for output, where MTok means one million tokens. Requests made through the Batch API receive a 50% discount, and the discount covers input tokens and output tokens alike. Halving the base rates gives $4 per million input tokens and $20 per million output tokens for batched Claude Mythos 5.2 requests. The model is available to verified organizations only.